# How to deploy the Claude Desktop app for Claude Cowork in an enterprise

Claude Cowork is the Claude product in which users delegate multi-step work. Tasks that involve local files, desktop applications or the browser need the Claude Desktop app, which is available for macOS, Windows and Linux (Debian and Ubuntu, in beta).

**1. Confirm the foundations.** Deployment comes after three things are confirmed working: identity, access controls and connectors, which link Claude to tools such as Slack, Google Workspace and M365. If any of the three is still unconfirmed, hold the deployment.

**2. Distribute the installer.** You have two routes. Push the installer through your MDM (mobile device management) tool, or allow users to install the app themselves. On Windows, use the MSIX installer and not the .exe.

**3. Verify the deployment.** Check three things afterwards:

- The VM (virtual machine) image downloads.
- The app launches.
- The user authenticates through SSO (single sign-on).

**4. Wire observability.** Set up an OTEL (OpenTelemetry) endpoint so that Claude Cowork session data is exported to your SIEM (security information and event management) system or your observability platform. This feed gives you real-time telemetry for Cowork sessions at the level of individual events. If your organization is running parent-child, test the setup in a sandbox first.